A connector added with `claude mcp add --web` in Claude Code is stored on the user's claude.ai account. Because it lives on the account, the user's Claude Code configuration stays the same after the remote MCP server is added. The connector then works in two places, claude.ai and Claude Code, as stated in the claude.com changelog entry "Add connectors from your terminal" from Dec 3, 2026.